**Why Claude goes quiet in Slack group DMs**

After an admin turns Claude Tag off for a Slack workspace and back on for a few selected channels, group DMs in that workspace get no answers from Claude. They can't be added to the selected list either, because a group DM doesn't qualify as a chosen channel. The behavior comes from the **Enable Claude Tag** switch: group DMs fall under whichever such switch covers their workspace, and Claude stays silent in them for as long as it's off.